A gcloud access token can authorize a request for an organization's Claude Workspaces. The shell runs `gcloud auth application-default print-access-token` inline and places the output in the `Authorization: Bearer` header, where the direct Claude API example uses an Anthropic API key. The request goes to a project-scoped URL on `claude.googleapis.com`. This form of the beta List Workspaces call is the one for Google Cloud, Anthropic managed.

```bash
curl https://claude.googleapis.com/v1/projects/$ANTHROPIC_GOOGLE_CLOUD_PROJECT/locations/global/claudeOrganization/invoke/v1/organizations/workspaces \
    -H 'anthropic-version: 2026-10-21' \
    -H "Authorization: Bearer $(gcloud auth application-default print-access-token)"
```